**Prompt caching and the OpenAI SDK compatibility layer**

Prompt caching is a Claude API feature that is not supported through the OpenAI SDK compatibility layer, the route by which official OpenAI SDKs call Claude models. To use it, a developer calls the native Claude API. Prompt caching belongs to the full feature set, alongside PDF processing, citations and thinking, for which Anthropic recommends the native interface over the compatibility layer.